Before a two-week holiday, Amara, who coordinates a data platform team, wonders whether the Friday summary in the team's channel will lapse while she is away. She considers asking a colleague to request it again each week.

No one has to. The summary comes from a Claude Tag routine, scheduled work that Claude carries out with Claude Tag in the channel and the team's tracker connected. Once a weekly digest routine is set up, it keeps to its schedule, in this case every Friday, until someone in the channel changes or pauses it. The opposite also holds: if the whole team takes a week off and wants no post, the digest will still arrive unless somebody in the channel pauses the routine. Amara can leave, and her teammates keep the ability to change or pause it.